**Worktrees in a disconnected SSH session**

A worktree is an option when starting a session in Claude Desktop, and it's one to skip for an SSH session that will keep running after you disconnect. In an SSH session, Claude Code works on a remote machine and can continue after you close your laptop, go offline, or quit Desktop. Edits in a worktree can fail during that disconnected time, so start such a session without one.